**`--confine-repo-settings` and runner messages**

The `--confine-repo-settings` flag is one of two topics to check when a Claude Code self-hosted environment shows `The runner doesn't allow a setting in` or `The runner can't read`. The other topic is repository-committed permission rules, meaning permission rules committed to the repository. Both messages refer to the self-hosted runner, and both relate to the same flag and the same rules.